**How can I keep the Zoom SDK token in a file and not hardcode it in my Windows C++ app?**

The Zoom plugin (partner-built, in Anthropic's knowledge-work-plugins repository) has a Windows Meeting SDK example function, `LoadJWTFromConfig`, that reads the JWT (JSON Web Token) from `config.json` using `json/json.h` and a `Json::Value` named `config`. It reports an error and returns false if the file is missing, fails to parse, or lacks `sdk_jwt`. On success it converts the token to a wide string:

```cpp
std::string jwt_str = config["sdk_jwt"].asString();
jwt_token = std::wstring(jwt_str.begin(), jwt_str.end());
```

The sample file has three keys, all with placeholder values:

```json
{
  "sdk_jwt": "eyJhbGciOiJIUzI1NiIsInR5cCI6IkpXVCJ9...",
  "meeting_number": "1234567890",
  "passcode": "meeting_password"
}
```